A university lecturer has split her seminar into eight groups and realizes she forgot to tell them which question to tackle next. Visiting each group in turn would take too long, so she asks the department's programmer for a way to reach everyone at once from their custom Windows app.

The Zoom Windows Meeting SDK lets the Admin role, `IBOAdmin`, send one message to all breakout rooms with `BroadcastMessage(message)`. A host typically holds the Admin role, as does a co-host. The call returns a bool that says whether it succeeded. The Zoom plugin's breakout rooms example wraps it in a small function that first confirms the admin pointer exists:

```cpp
void BroadcastMessage(IBOAdmin* admin, const wchar_t* message) {
    if (!admin) return;

    bool success = admin->BroadcastMessage(message);
    std::wcout << L"[BO] Broadcast: " << (success ? L"OK" : L"FAILED") << std::endl;
}
```